# When a website needs the person: the secure sign-in form and the CAPTCHA card

Claude Desktop on third-party (3P) includes a built-in browser, shown in the **Browser** pane, where Claude works with web pages. Some steps on a site need the user, and from Claude Desktop 20.3155.0 onward Claude has two ways to hand over such a step during a task.

The first is the **secure sign-in form**. The user types a password or a one-time code into the form, and Claude Desktop enters that value on the site. What the user types is held only in memory and isn't sent to Anthropic. The form is designed to keep the entry out of the conversation with Claude, but some risk remains: Claude may be able to read the value if the site displays what was entered.

The second is the **CAPTCHA card**, which names the site that is asking whether the user is human. It offers two choices. **Go to the page** lets the user complete the check, and **Dismiss** has Claude leave the check alone.

The form has limits. It needs Claude Desktop on macOS or Windows, and some sites don't get it. Where the configuration key `projectCoordinatorEnabled` is `true`, it is also absent from tasks that belong to a project. In any of these cases the user signs in on the site itself, in the **Browser** pane.

Administrators won't find a separate setting for the form or the card, since both arrive with the built-in browser. An organization that also has Claude in Chrome turned on (Anthropic's browser extension, available on 3P only to organizations managed from the Enterprise Admin Console) gets one more placement: Claude can show the secure sign-in form for a site in the user's own browser, once the extension is a version that supports the form.